**Keeping one creator per person across Entra ID client applications**

Microsoft Entra ID issues the same person a different `sub` value for every client application. On a self-hosted Claude Managed Agents server with default settings, someone who uses two client applications would therefore be recorded as two separate creators. The fix is a single setting in the Entra ID entry under `auth.issuers` in the settings file:

```yaml
subject_claim: oid
```